**Why a history cleaner shouldn't tidy away handover markers**

A helper that sorts content blocks by type, or strips types it doesn't recognize, can get a later Claude API request rejected. The rejection happens when the request sends thinking from both sides of a model handover and the marker between them is gone or out of place, since the API validates that thinking by the marker's position. The marker is the `fallback` block from server-side fallback (beta), and it belongs exactly where it first appeared.